Added your own mounts or Compose files to self-hosted Claude Managed Agents 0.15.0 or earlier? A Docker Compose upgrade leaves the server unable to find them until four things change. In your own Compose files, relative paths climb a level (`./bin` becomes `../bin`, for instance) because Compose files now live in the `compose` directory, and the service `cma-onprem` becomes `cma-server`. Inside containers, `/run/cma-onprem/` turns into `/run/cma-server/` and `/etc/cma-onprem/` into `/etc/cma-server/`. Apply the edits in the new `.env`, `compose.config.yaml`, and Compose files.